**`user_oauth` authentication type**

`user_oauth` is the value of `authentication.type` in the profile for a sandbox where an agent serves a Linked billing customer, under Claude Platform OAuth (a Beta Service). The profile is stored at `configs/customer.json` inside the sandbox's configuration directory:

```json
{
  "version": "1.0",
  "authentication": {
    "type": "user_oauth"
  }
}
```

No `client_id` belongs in this profile. When one is present, the SDK expects to find a refresh token in the file and refreshes the token itself, although a sandbox should hold only the access token.